Incremental authorization becomes simpler when MCP servers send the WWW-Authenticate header. If a client asks for a tool that needs additional scopes, the server can reply with a WWW-Authenticate challenge naming them. That benefit is why the Model Context Protocol proposal SEP-985, created 2025-07-16, chose SHOULD for servers returning the header, a small and deliberate departure from the weaker MAY in RFC 9728. Having reached Final status, SEP-985 does not track later protocol changes, which are documented in the current MCP specification and its changelog.